Sidecar files are how a `/claude-api build-eval` eval stores images, screenshots and generated files from a Claude app. Each artifact is saved as its own file and then referenced through the structured `attachments` slot, which lets the report show it inline. The location of the reference depends on direction. Inputs are attached on the case's row in `results.jsonl`, while outputs are attached on the turn in the trace file, `traces/<id>_rep<k>.json`.